"Eligible customers," "All other customers," and "Internal" are the three Claude Console workspaces that a platform uses when it offers zero data retention (ZDR) on Covered Models under Legacy ZDR. "Eligible customers" carries requests made for customers confirmed as eligible for ZDR. "All other customers" carries Covered Model requests for every other customer, with 30-day data retention. "Internal" carries the company's own usage, such as development, testing, and evals. All three can be in the same organization.